**What does "bound at the organization level" refer to? My Claude Tag API request failed with that phrase, and I'm sure I pasted the key correctly.**

A typo would look different: a key that the Claude Tag API doesn't recognize returns `401`. You got a `403` with the code `organization_level_scoped_api_key_required` and this message:

```text
this API takes a scoped API key that is bound at the organization level
```

The problem is the kind of key. This API, which is in beta and limited to Claude Enterprise organizations, accepts an Enterprise Admin API key that belongs to the organization as a whole, and what you sent isn't one. Your organization's primary owner is the person to ask for such a key. Once you have it, send it in the `x-api-key` header.